**My job marks a month "final" once `dataRefreshedAt` passes the last day and the rows sum to the total. Sound logic?**

No, that test can pass on an incomplete month. In the beta Usage and Cost Analytics API, `data_refreshed_at` (`dataRefreshedAt` in Java and PHP, `DataRefreshedAt` in C# and Go) isn't a completeness marker. A month can still be incomplete when the timestamp is after the month's end and the rows add up, because usage and cost can change later under the API's data freshness rules.

Swapping in a calendar cutoff won't fix the job either: no fixed date marks a month as final, and changes to a past month's rows are expected.